**New to the Claude API. How can my code tell why a response ended?**

Read the `stop_reason` field on the response, which is `response.stop_reason` in the Python SDK. It reports why the model stopped generating and takes one of seven values:

- `end_turn`: Claude finished naturally.
- `max_tokens`: the `max_tokens` limit was hit.
- `stop_sequence`: a custom stop sequence was hit.
- `tool_use`: Claude wants a tool called.
- `pause_turn`: the model paused and can be resumed.
- `refusal`: Claude refused for safety reasons.
- `schema_enforcement_failed`: the output never matched your schema.

Several of these need action from your application, such as executing a tool or discarding output, so branch on the value before using the content.